The developer of an online tutoring app has asked a cloud administrator to create an Azure key for encrypting the app's Claude data. The administrator has no Anthropic login and replies, "What do I need from you to label this key as ours?"

For customer-managed encryption keys (CMEK) with Azure Key Vault, whoever creates the key needs the Anthropic organization ID. This is the UUID without the `org_` prefix, written in lowercase. The developer can copy it from one of two places:

- In the Claude Console, the Organization page at https://platform.claude.com/settings/organization.
- In claude.ai, the **Organization and access** page under **Organization settings**.

The administrator puts that value in place of `<ORGANIZATION_UUID>` in the key's tag, and verification fails without this tag:

```bash
--tags anthropic-org-<ORGANIZATION_UUID>=true
```